**Q: Long-running jobs over MCP. What's the official way, and how settled is it?**

Look at **MCP Tasks**, an official Model Context Protocol extension kept in the `modelcontextprotocol/ext-tasks` repository. It provides asynchronous task execution for long-running operations, with polling, mid-flight input and durable handles.

As for maturity, MCP Tasks is at the Beta stage, and its intended destination is Core, meaning promotion into the core MCP specification. Beta has specific terms: real usage is welcome, any protocol change is still allowed, and breaking changes are expected to be rare and are documented. The Core destination may also change while the extension remains in Beta. MCP Tasks is therefore an optional extension and not yet a part of the core protocol.